**Claude called `web_fetch` and my own `run_command` tool together, but there's no fetch result and no `pause_turn`. Is this a bug?**

This is expected on the Claude API. `web_fetch` is a server tool, which Anthropic runs. `run_command` is a client tool, a category covering user-defined tools and Anthropic-schema client tools such as the Bash tool. When both kinds land in one group of parallel calls, the API holds off on the server tool and returns immediately so you can run yours first.

The stop reason is `"tool_use"`, not `"pause_turn"`, and both calls appear without a server result block:

```json
{
  "stop_reason": "tool_use",
  "content": [
    {
      "type": "server_tool_use",
      "id": "srvtoolu_01HxbWnMRmbWyMfUtJKC45rA",
      "name": "web_fetch",
      "input": { "url": "https://example.com/article" }
    },
    {
      "type": "tool_use",
      "id": "toolu_01PjgRJLbXrXEMZwDNYLnBqk",
      "name": "run_command",
      "input": { "command": "uname -a" }
    }
  ]
}
```